A fitness tracker's repository calls the Claude API from GitHub Actions on pushes to `main`. Now an environment-gated deployment job needs access too, but its runs don't match the existing trust setting, and a teammate suggests a wildcard.

The setting is a federation rule in Workload Identity Federation (WIF), which determines which runs may exchange GitHub's token for a short-lived Anthropic access token. The mismatch comes from the token's `sub` claim, whose final segment differs by event: `ref:...`, `environment:...` or `pull_request`. A `subject_prefix` of `repo:your-org/your-repo:ref:refs/heads/main` fits only the first form.

Loosening is appropriate only when one rule must match several event types from the same repository, as here. In that case, pair the wildcard with a `claims.ref` constraint:

```json
{
  "subject_prefix": "repo:your-org/your-repo:*",
  "audience": "https://api.anthropic.com",
  "claims": { "ref": "refs/heads/main" }
}
```

Otherwise, keep the rule as specific as the workload allows, covering only runs you intend to trust.